To collect feedback from members on how they use Claude, an Enterprise admin needs to supply a name, a date window, an audience, and the surface on which the questions will show up, then review the questions and look over a preview. The finished work can be scheduled or kept as a draft. All of this begins by navigating to Analytics > Surveys and clicking "New survey" in the upper right corner. Claude surveys are a beta feature on Enterprise plans.